Mei is building an internal tool that manages her company's Zoom apps, and she wants one list of every call available for that job, along with the address to send them to.

The Zoom plugin, in the `partner-built` folder of Anthropic's `knowledge-work-plugins` GitHub repository, includes such a list. The file is `partner-built/zoom-plugin/skills/rest-api/references/marketplace-apps.md`, an endpoint inventory for the Zoom Marketplace API. It mirrors the official Zoom API Hub OpenAPI document, and its methods and paths are generated from that document's `paths` object:

```
https://developers.zoom.us/api-hub/marketplace/methods/endpoints.json
```

The base URL for the endpoints is `https://api.zoom.us/v2`. Mei joins that base to any path in the inventory. Listing apps, for example, becomes:

```
GET https://api.zoom.us/v2/marketplace/apps
```

For authentication details, the file points to `authentication.md`.